**Q: Claude Tag left a file out of its review, but I can open that file in Google Drive just fine. Doesn't it see everything I see?**

Not necessarily. Claude Tag can reach only what the connected account can see in that tool. The connected account is the one behind the Slack channel's connection to Google Drive, Notion, Confluence, or a similar tool, so the fact that you can open a file doesn't tell you whether Claude can.

When a document is missing from a review, ask an admin to share it with the connected account. If you aren't sure the channel is connected to the tool at all, ask `@Claude what can you access from this channel?` first.